Hannah, a data engineer, has finished giving Claude new instructions in a long-running pipeline refactor. She wants to leave this conversation and get back to the overview of her other Claude Code jobs, but she isn't sure which exit to use, since she opened this one directly from her shell.

Leaving an open background session is called detaching. She has two ways to do it: press `←` when the prompt is empty, or run:

```text
/exit
```

Either one detaches and returns her to agent view, the research-preview screen (`claude agents`) that lists every background session. It doesn't matter how she got in. The result is the same whether she opened the session from a row in agent view or ran `claude attach <id>` from her shell. The refactor keeps running after she leaves.